**PHP and Python: who remembers which preview belongs to which message?**

*My team uses PHP for the web app and Python for tooling, both against Claude Managed Agents. Does the SDK remember previews per message for us?*

Your code does. With the Python, TypeScript and PHP SDKs for Claude Managed Agents (beta), the accumulator helper handles only the content-block `index`. You maintain a map from event `id` to preview and fold each `event_delta` into the entry with the matching `id`. In Python, the map can be declared like this:

```python
previews: dict[str, BetaManagedAgentsAgentMessageEvent] = {}
```

Each key is the ID of an upcoming `agent.message`, and each value is a snapshot of its text so far. The Go, Java, Ruby and C# helpers key previews by event ID themselves.